Some applications insert a throwaway `user` message such as "Checking on the upload" just before they deliver an async tool's late result, meaning a `tool_result` for a call that was earlier answered with `status: "running"`. If that line tells Claude nothing useful, dropping it is a valid repair. If it holds a real instruction, moving it behind the results preserves it. Both edits address the same Claude Messages API failure, the 400 error `` `tool_result` blocks must come before other content ``.